**Getting a smart report to answer your own questions**

You can point a Claude Enterprise smart report, an analysis of how a team uses Claude, at the questions your organization cares about. Do this before the report runs: pick a saved or pre-built template and edit its questions to fit your needs. One limit applies, which is that you can't ask about restricted topics. The finished report places Claude's responses, along with the sessions behind them, under "Answers to custom questions."